Pasting an API key into a third-party app is one way to let that app run Claude for an organization. Approving a connection is another, and it keeps both the API key and the Claude password out of the app's hands. This second route is linked billing, which an Admin or Billing member of a Claude Console organization sets up. It is in beta and works only with apps that already offer it.